After a university's web team tightens the browser rules that limit what its pages may load, the Zoom assistant on the admissions site stops working. The site administrator needs to know what to allow again.

Those rules are CSP, short for Content Security Policy. The virtual-agent web troubleshooting guide in the Zoom plugin, a partner-built Claude plugin in Anthropic's knowledge-work-plugins repository, handles the case where CSP blocks the Zoom SDK in two steps.

The first step is to add CSP directives for the paths that the SDK requires. The guide names five kinds: script, connect, media, font and image. Allowing scripts alone would leave four of them unaddressed.

The second step is to re-test with the browser console open, looking for wasm or websocket policy errors. The administrator updates the policy, reloads the admissions page and reads the console for either kind of error.